An events coordinator, Henrik, uses a browser agent to complete vendor registration pages. One page has a text box for the company name, a dropdown for the booth size and a tick box for electricity. He asks his developer whether each control needs its own handling.

A single action covers all three. In the Claude Messages API, the browser toolset's `form_input` action sets the value of a form element: an input, a textarea, a select or a checkbox. What differs is the value supplied. A checkbox takes a boolean, and a select takes an option value or text.

Ticking the electricity box looks like this:

```json
{"target": {"type": "ref", "ref": "ref_7"}, "value": true}
```

For the dropdown, `target` would hold that element's reference from a prior `read_page` or `find` result, and `value` would hold the chosen option's value or text.